**Multi-language transcription as a Zoom meeting setting**

Multi-language transcription is a feature that must be enabled in the meeting settings for translation to work, according to the Windows Meeting SDK captions guide in the Zoom plugin (anthropics/knowledge-work-plugins). The guide lists this first among its common pitfalls. An app can check whether the feature is on with `IsMultiLanguageTranscriptionEnabled()` on the `IClosedCaptionController`, which the guide's examples store in `g_captionController`.

```cpp
std::cout << "Multi-language transcription: " 
          << g_captionController->IsMultiLanguageTranscriptionEnabled() << std::endl;
```